**Working from the token when you must**

Sometimes the JWT is what you have to debug from after Claude Platform rejects a federated exchange. Decode it first so the claims are readable. Next ask whether the issuer is right (`iss`), then the audience (`aud`), then the subject (`sub`) together with every `claims` entry in the rule. Fifth come the timestamps `exp`, `nbf` and `iat`. The last question is whether the issuer's public keys, its JWKS, are reachable. These six steps, taken in that order, form the manual troubleshooting sequence for Workload Identity Federation.